**Only selected roles** is an **Inspect** option in Claude Enterprise Inference hooks that limits inspection by your AI security server to part of the organization, which suits a first trial. Turn on **Limit by role**, set **Inspect** to this option, and pick roles in the dialog box that opens. Afterward, a member is inspected only when set to **Custom roles** and assigned one of the selected roles. A member set to **User**, **Owner**, **Primary owner** or any other role goes uninspected, even while assigned a selected role.